**Retrying or resuming a subagent after an API error**

Retrying the task and resuming the subagent are the two ways to recover in Claude Code after a subagent's run ends on an API error, such as a usage limit or a repeated server error. A subagent is a specialized assistant that Claude delegates work to, and it reports such a failure back to Claude. You request either option by asking Claude. Make the request once the underlying API error has cleared.